**Q: Why do files I download from Claude Desktop have underscores where the ampersands and emoji should be?**

Claude Desktop v18.35363.2, released 2026-12-04, changed how file names are written for downloads and automatic saves that skip the save dialog. In those cases, characters such as ampersands, quotes and emoji were replaced with underscores. A file named `R&D notes.md`, for example, would be saved as `R_D notes.md`.

The change was described for saves that happen without the save dialog, so check whether your file went that route. Ampersands, quotes and emoji were given as examples of the affected characters, not as a complete list, so other characters in a file name may turn into underscores too.